Releasing video subscriptions happens at two levels in the Windows Canvas API example of the partner-built Zoom plugin for Claude. When the whole session is left, one call removes the self subscription and all remote ones: `UnsubscribeAll()` on the `VideoCanvasManager`, made from `onSessionLeave`. When only some participants depart, each user in the supplied list is passed to `UnsubscribeFromUser`, and that loop sits in the Zoom Video SDK delegate callback `onUserLeave`.

```cpp
// in onUserLeave
for (int i = 0; i < userList->GetCount(); i++) {
    m_videoManager->UnsubscribeFromUser(userList->GetItem(i));
}

// in onSessionLeave
m_videoManager->UnsubscribeAll();
```